**What switches the `ant` CLI to Anthropic-managed Google Cloud**

Setting any one of three values makes the `ant` CLI use Claude Models on Google Cloud (Anthropic managed): the project, the workspace ID or the location. A flag such as `--google-cloud-workspace-id` counts, and so does a variable such as `ANTHROPIC_GOOGLE_CLOUD_LOCATION`. This assumes a current `ant`, with 1.43.0 or later recommended. One variable does not trigger the switch when nothing else is set, namely `GOOGLE_CLOUD_PROJECT`.

```bash
export ANTHROPIC_GOOGLE_CLOUD_WORKSPACE_ID="wrkspc_..."  # makes ant use this platform
```